**Q: What's the "home" in Zoom's `dashboard_home:read:admin`? I can't tell from the name what I'd get.**

It is the overview scope. The classic OAuth scopes reference in the Zoom plugin for Claude (anthropics/knowledge-work-plugins) describes `dashboard_home:read:admin` as "View overview of usage statistics for Meetings and Zoom Rooms". Seven APIs are associated with it:

- Get issues of Zoom Rooms
- Get top 25 Zoom Rooms with issues
- List client meeting satisfaction
- List Zoom meetings client feedback
- Get zoom meetings client feedback
- Get meeting quality scores
- List the client versions

The list mixes Zoom Rooms issue reports with meeting feedback, satisfaction, quality scores and client versions.